Comparing positions on liability caps across past vendor matters requires reading several matter folders at once. In the commercial-legal plugin from anthropics/claude-for-legal, the matter-workspace skill permits this under two conditions together. The user has to ask explicitly for the cross-matter view, since a skill otherwise loads the active matter and nothing else. A flag in the practice-level CLAUDE.md also has to be `on`. That flag is `Cross-matter context:`, and turning it on does not change the default of loading a single matter.